Fable and Mythos models are supported in Claude Managed Agents (beta), in addition to Opus, Sonnet, and Haiku models. Three Fable IDs and four Mythos IDs are included. Both families appear in versions 5, 5-1, and 5-2, and Mythos also has a preview ID.

```text
claude-fable-5-2
claude-fable-5-1
claude-fable-5
claude-mythos-5-2
claude-mythos-5-1
claude-mythos-5
claude-mythos-preview
```